**Fixing a refused credentials file without listing the host**

An administrator whose Google credentials file has the organization's own host in `token_url` or `service_account_impersonation_url` sees it refused by Claude Desktop on 3P from version 18.57950.2. Adding the host to `CLAUDE_CODE_GOOGLE_CREDENTIAL_HOSTS` is one fix, but the file can also be dropped in favor of an executable that prints a bearer token for Google Cloud's Agent Platform (formerly Vertex AI). If the configuration has `inferenceCredentialKind`, its value must become `helper-script`. The key that takes the file's place is `inferenceCredentialHelper`.